The `/onboarding` skill of Anthropic's HR plugin (`human-resources`, in the GitHub repository anthropics/knowledge-work-plugins) outputs its onboarding plan as Markdown. The plan opens with a header carrying the new hire's name, role, start date, team and manager:

```markdown
## Onboarding Plan: [Name] — [Role]
**Start Date:** [Date] | **Team:** [Team] | **Manager:** [Manager]
```

Eight sections follow in order: Pre-Start (Before Day 1), Day 1, Week 1, 30-Day Goals, 60-Day Goals, 90-Day Goals, Key Contacts and Tools Access Needed.